**Q: I saw a February 2027 deadline for CVP Defense Access in Claude Console. If we miss it, are we kicked out of the program?**

Your access turns off, but only until you comply. Participants in Anthropic's Cyber Verification Program (CVP) who have Defense Access, the tier for work such as incident response and malware analysis, must meet the updated security requirements by February 28, 2027. If the requirements aren't met by then, CVP access turns off until they are.

One change tied to that date concerns API keys in Claude Console workspaces. Until then, Defense Access allows only keys that expire within seven days, and afterward it allows none.